# Support reply: "User profiles raise NotImplementedError in Ruby"

Hi,

The `NotImplementedError` comes from your SDK client. On Claude Models on Google Cloud (Anthropic managed), Ruby clients before 2.3.0 raise it for user profile calls. Moving to the latest Ruby client fixes it.

You wrote that a colleague went through Vertex AI's feature list to find the cause. That list describes another product. Vertex AI is Google's platform, called "Claude Models on Google Cloud (Google managed)" in the docs. Yours is operated by Anthropic and follows the first-party Claude API, with some exceptions of its own.

Since your company has services in other languages too, here is what an outdated client does in each:

| SDK | Affected versions | What goes wrong |
|---|---|---|
| Ruby | before 2.3.0 | Raises `NotImplementedError` |
| Go | before 2.3.0 | Offers only `client.Beta.UserProfiles` |
| Python | before 2.3.0 | Calls go to the workspace URL |
| TypeScript `@anthropic-ai/google-cloud-sdk` | before 1.1.1 | Calls go to the workspace URL |
| Java | before 3.3.0 | Calls go to the workspace URL |
| C# `Anthropic.GoogleCloud` | before 1.0.1 | Calls go to the workspace URL |
| PHP | before 1.3.0 | Calls go to the workspace URL |

Your teammates therefore won't see the exception you saw. In five of the seven languages the old client does send a request, but to the wrong address, and searching their logs for `NotImplementedError` will turn up nothing.

If a service can't take the upgrade yet, it has a second option: call the organization-level base URL for user profile operations. The platform's documentation page covers that URL.

Regards,
Developer support